Teachers in pk–12 settings who want a structured way to bring AI into everyday tasks, from planning a lesson to communicating with parents, can use a model built on four competencies. Those four are Delegation, Description, Discernment and Diligence, and because each begins with the letter D they are called the 4Ds. Together they form the 4D Framework, or AI Fluency Framework, which Claude Academy's AI Fluency for K-12 Educators course applies to educators' work.